**Claude Code stopped updating itself for our developers after they signed in to the organization. Is that a console setting?**

Check **Block nonessential telemetry** on the **Telemetry & updates** page of the Enterprise Admin Console, under **Organization settings > Desktop 3P**. The name mentions only telemetry, but when this switch is on, Claude Code turns off its automatic updates. It is one of the Desktop 3P fields that Claude Code follows, so a value that you saved earlier for Claude Desktop reaches the terminal when a developer signs in to your organization. Developers can't undo it through their own settings files, because those files can't override console settings while the developer is signed in.